**Brokered sign-in requirements for the Microsoft 365 connector**

Brokered sign-in in Claude for Government's Microsoft 365 connector for Claude Desktop requires the broker redirect URIs on the Entra app registration and **Allow public client flows** set to **Yes**. Each device has requirements too.

- **Windows:** the device is Entra joined, Entra hybrid joined or Entra registered.
- **macOS:** the Mac is enrolled in device management and registered in Entra ID. **Intune Company Portal** is installed, and an **Extensible SSO** configuration profile of type **Redirect**, pointed at the Microsoft Enterprise SSO plug-in, is deployed through device management.